A travel agency's developer has an agent that looks up temperatures for several destinations. The lookups change nothing, and he would like Claude to run them side by side rather than one after another.

In the Claude Agent SDK, the tool annotation `readOnlyHint` is the setting he needs. It states that a custom tool does not modify its environment, and it controls whether the tool can be called in parallel with other read-only tools. Its default is `false`, so he has to turn it on. In TypeScript it goes in the fifth argument of `tool()`:

```typescript
tool(
  "get_temperature",
  "Get the current temperature at a location",
  { latitude: z.number(), longitude: z.number() },
  async (args) => ({ content: [{ type: "text", text: `...` }] }),
  { annotations: { readOnlyHint: true } }
);
```

With the hint set to `true`, Claude can batch these calls with other read-only calls. The hint does not prevent writes, so it belongs only on handlers with no side effects.